Three things must be finished before a data subject receives their data, a portability export or confirmation of deletion: the requester's identity has been verified, the data has been located, and exemptions have been analyzed. The due date is the statutory deadline unless the internal SLA is tighter, in which case the SLA governs. These conditions define the substantive response letter, labeled Step 5b in `dsar-response`, the skill for Data Subject Access Requests in the privacy-legal plugin of Anthropic's claude-for-legal repository.